Adding a beta flag to an existing Ruby call can mean changing the method as well as the arguments. Code that uses `client.messages.create` in the Anthropic Ruby SDK is on the non-beta path, and it has to move to `client.beta.messages.create`. The reason is that `client.beta` methods are the only ones on which `betas:` is valid.

```ruby
client.beta.messages.create(
  model: :"claude-fable-5-2",
  max_tokens: 16000,
  fallbacks: [{model: "claude-opus-4-8"}],
  messages: [{ role: "user", content: "Summarize the key points" }],
  betas: ["server-side-fallback-2026-07-01"]
)
```